**Q: Will a pre-4.6 Claude model just quietly run in the US if I pass `inference_geo: "us"` on the Messages API? And do I pay the US premium for it?**

No on both counts. `inference_geo`, the request parameter that chooses where model inference runs, is supported only on Claude 4.6 and later models. A model older than that doesn't ignore the parameter: the Claude API rejects the request with a 400 error.

Leave `inference_geo` out when you call those older models. Their requests are billed at standard pricing, so the 1.1x multiplier for US-only inference never touches them. If you want to choose the inference geo per request, move that call to a supported model such as Claude Sonnet 4.6, Claude Opus 4.6 or Claude Opus 5.6.